Marco, a contractor, runs `terraform apply` to create a company-wide event endpoint, and the API answers with a 404. The URL is valid and the configuration parses, so he suspects a typo somewhere.

For the `anthropic_beta_organization_webhook` resource in the Anthropic Terraform provider, a 404 may have nothing to do with the configuration. The resource requires an organization-level credential, and the API responds with a 404 in two situations. In the first, Anthropic hasn't enabled the feature for the organization. In the second, the `org:admin` token is tied to a workspace that isn't the default one. Marco should check which workspace his `org:admin` token is tied to, and whether Anthropic has turned the feature on for his client's organization.